**I'm building a little admin table of our Claude API files and want to plan the columns. What kind of object comes back when I ask for one file's metadata, and which fields can I expect to see?**

The Claude API's Get File Metadata endpoint, `GET /v1/files/{file_id}`, returns an object of type `FileMetadata`. The example 200 response for this endpoint carries eight fields: `id`, `created_at`, `filename`, `mime_type`, `size_bytes`, `type`, `downloadable` and `expires_at`.

In that example, `id`, `filename`, `mime_type` and `type` are strings, `created_at` and `expires_at` are timestamps written as strings, `size_bytes` is a number and `downloadable` is a boolean. For an admin table, `filename`, `mime_type`, `size_bytes`, `created_at` and `expires_at` are natural columns, with `id` identifying each row.